An in-house attorney at a furniture manufacturer fields requests from colleagues who want to use off-the-shelf AI tools at work. Her company builds no AI products, so questions about product features would miss the mark. The cold-start interview of the ai-governance-legal plugin, in Anthropic's claude-for-legal repository, tailors its scenario prompts to the builder/deployer profile, where a deployer uses AI rather than building it.

For deployers and internal use it offers five scenarios: HR using AI to screen resumes before a recruiter looks at them; a manager summarizing performance review notes before writing their own; customer support drafting responses that a human reviews and sends; finance flagging anomalies in expense reports; and legal using an AI assistant to first-draft NDAs. She rates each as approved, conditional or never, and her answers form the company's use case registry.